Hana, who builds internal tools for a library network, already has Python functions for looking up loans and renewals. She would like Claude to call them without her writing a separate description of each function's inputs.

The `beta_tool` decorator in the Anthropic Python SDK does this. Placed on a function, it makes that function accessible to Claude as a tool: it extracts the function's arguments and docstring and provides them to Claude as tool metadata.

```python
from anthropic import beta_tool

@beta_tool
def lookup_loan(loan_id: str) -> dict:
    """Return the details of a library loan."""
    ...
```

Here the argument `loan_id` and the docstring sentence are what the decorator passes along, so Hana writes them with Claude as the reader. The Claude Cookbook's compaction recipe of November 24, 2025, which requires Anthropic SDK 0.74.1 or later, uses `beta_tool` this way for its support-ticket tools.